While reading through Anthropic's browser automation example, a front-end developer wonders how a web page's structure gets turned into text with references to individual elements, and where that code came from. In the browser-use-demo of the anthropics/claude-quickstarts repository, the relevant file is `browser_use_demo/browser_tool_utils/browser_dom_script.js`. According to the demo's changelog, it was modified on 9/23/25 from Microsoft Playwright's `packages/injected/src/ariaSnapshot.ts`, found at https://github.com/microsoft/playwright/blob/main/packages/injected/src/ariaSnapshot.ts.

The script adapts Playwright's accessibility tree generation for use with the browser tools API. The changelog lists what the implementation includes alongside the tree extraction: element reference tracking, visibility filtering, and YAML-formatted output. To see what was adapted, the developer can open the Playwright TypeScript file next to the demo's JavaScript file and compare the two.